**Questions about the two documents in Claude's HIPAA setup flow**

When the Primary Owner of a Claude Enterprise organization enables HIPAA, two documents appear: the Business Associate Agreement (BAA) and the Implementation Guide for HIPAA Entities.

**Where do they appear?**
The path is Organization settings > Data and privacy > HIPAA Compliance. Clicking "Enable" opens the consent flow. The BAA comes first, to be downloaded and reviewed before clicking "Next." The Implementation Guide follows in the same way, and the last click is "Accept and enable HIPAA."

**Can either review be skipped?**
No. Both documents must be reviewed before accepting, because the organization's transition is irreversible.

**How is the BAA signed?**
Eligible Enterprise organizations accept it by clicking the final button. Nothing has to be signed and returned, and no sales or legal cycle is required.

**Is the wording negotiable?**
The BAA offered through the self-serve flow is a standard agreement and can't be modified.

**Does accepting it cover every Claude feature?**
It does not. With HIPAA enabled, a feature is covered by the BAA, available but not covered, or disabled. Protected health information (PHI) should go only through covered features, so administrators have to learn each feature's category and configure the workspace accordingly.

**Where is each feature's category listed?**
The Implementation Guide lists the status of every feature and is the authoritative source. It also contains detailed implementation requirements and technical specifications.

**How does someone get the Implementation Guide?**
It is hosted on the Anthropic Trust Center and can be downloaded directly during the setup flow. Viewing it requires requesting access, and requests from domains matching existing customer accounts are approved automatically.